**`jwks.type` and whether the issuer URL is fetched**

`jwks.type` on a Claude API federation issuer, an OIDC provider registered for workload identity federation, determines whether Anthropic fetches the issuer URL. With `discovery` and no `discovery_base` set, the issuer URL must be publicly reachable over HTTPS, because Anthropic retrieves the discovery document from it. With `explicit_url` or `inline`, the issuer URL is only matched as the JWT's `iss` claim and is not fetched.